The TinyFish listing in the Claude marketplace names a set of common uses for the plugin. They are web scraping and data extraction behind logins and navigation; scraping tables, app reviews and local businesses for lead generation; scraping public social media profiles and posts; website screenshots; public records and trademark search; downloading invoices, receipts and billing statements from a customer portal; research across many sources; and pulling live data from web apps.